Suppose the Claude API specifies an integer for a body field named `x`, and you want the Anthropic Go SDK to send a float there. The struct's typed field cannot hold it, but a map of extra body fields can, and its entries win over struct fields with the same key. Request structs accept that map through `SetExtraFields`, shown here on an illustrative struct `p`:

```go
p.SetExtraFields(map[string]any{"x": 0.01})
```

Pass only trusted data to this method; that restriction exists for security reasons.